**Q: Do VM Scale Set instances use a different token URL than plain VMs for Claude API federation? I need the exact header and version.**

They use the same one. Azure VMs and VM Scale Sets both get their managed identity token from the Azure Instance Metadata Service (IMDS), the local endpoint available once you attach the identity. The request needs these parts:

- The URL is `http://169.254.169.254/metadata/identity/oauth2/token`.
- The header is `Metadata: true`.
- The version is `api-version=2018-02-01`.

The result is a JWT issued by Microsoft Entra ID, which your workload exchanges with Anthropic at `POST /v1/oauth/token` under Workload Identity Federation (WIF). These values apply only to VMs and VM Scale Sets, since IMDS is not reachable on App Service, Functions or Container Apps.